Claude Code and the Claude in Chrome extension, available on paid plans, combine into a build-test-verify workflow. You build with Claude Code in your terminal and deploy to a URL that Claude can reach. You then test and verify in the browser with the extension. For debugging, Claude reads console errors, network requests, and DOM state directly. The integration is especially useful for live debugging, automated testing, and design verification, which means comparing Figma mocks to the built output.